**A new or changed host key in a Claude Desktop SSH session**

Claude Desktop refuses an SSH remote session when a host presents a different key than before. It also refuses when `~/.ssh/known_hosts` on the device lacks the key and nobody trusted it in the app. Connecting from a terminal on that device normally lets the user verify and store the current key before trying again, except under `StrictHostKeyChecking yes` with the device's OpenSSH client. Both situations produce the error "SSH host key verification failed".